An HR team asking Claude handbook questions wants answers it can trace and that don't overstate entitlements. That means answers drawn only from the project's documents, a quoted section with its heading, the employee group and location each answer applies to, and a plain statement when the documents are silent. It also means preserving policy words like "may" and "up to," and no recommended decision about a person. These rules go in the instructions of a Claude project, where each chat started there uses them.